**Marking one task as blocked by another (Python Agent SDK)**

To record that other tasks now block a given task, list their IDs in `addBlockedBy`; to record the tasks it now blocks, list those IDs in `addBlocks`. Both are optional inputs of `TaskUpdate`, the Python Agent SDK tool that patches the task named by the required `taskId`. The same call can also change `status`, `subject`, `description`, `activeForm`, `owner` or `metadata`.

```python
{
    "taskId": "task-b",
    "addBlockedBy": ["task-a"],
}
```

Unless you opt in, Claude Code v2.1.268 and later offers the tool only on Claude Opus 4.7, Claude Sonnet 4.6, Claude Haiku 4.5 and earlier models.